**Sessions that exit at startup on older versions with a managed MCP file**

On Claude Code versions earlier than v2.1.229, placing the enterprise managed MCP file, `managed-mcp.json`, on a self-hosted runner host made sessions quit as they started. Later versions handle that host by leaving out most control-plane-delivered MCP servers, claude.ai connectors among them. An operator of a self-hosted environment (public beta for Team and Enterprise plans) can recognize the old behavior by its error text:

```
You cannot dynamically configure MCP servers when an enterprise MCP config is present
```